The output contract of `k12-lesson-plan-creation`, a skill included with Claude for Teachers, requires exact agreement between the materials list and the lesson's phases. Every listed item is used by a named phase, and every counted set matches its enumeration, so "Picture cards, 18" lists 18 words. Anything a student page has students use, such as a handout, cards, a manipulative, a source or a tool, is named in the plan's Materials and also in the phase that uses it.